**Can Claude tell me when a Print.com job would arrive and what delivery costs?**

With the Print.com connector for Claude, yes. The connector gives shipping estimates by showing the available shipping options, and each option comes with four details: the carrier, the service, the price and the delivery date. That lets you see cost and arrival date together for every option on offer. One of the connector's eight tools is named `get_shipping_possibilities`. Print.com BV, which publishes the connector, lists this feature under the name "Shipping estimates."